The developer of a podcast transcript summarizer needs a dependable name by which Anthropic can recognize the service when it calls the Claude API. The company runs SPIRE today and may later switch to another identity product, so the name should not depend on vendor quirks.

SPIFFE, the workload identity standard that SPIRE implements, already supplies one. Each workload gets a stable URI, its SPIFFE ID:

```text
spiffe://<trust-domain>/<path>
```

SPIRE issues this identity on demand through the Workload API as a JWT-SVID, a signed JSON Web Token. The JWT-SVID spec defines `sub` as the SPIFFE ID, and the Workload API makes the caller supply `aud` when fetching. Both claims therefore work alike across SPIFFE implementations.

In Anthropic's Workload Identity Federation, the developer writes a federation rule matching the summarizer's SPIFFE ID and requests `https://api.anthropic.com` as the audience.